The `comments` paths of the Zoom Revenue Accelerator API handle comments on a conversation. The Zoom plugin's `revenue-accelerator.md` reference lists four non-deprecated operations for them:

```
GET    /zra/conversations/{conversationId}/comments
POST   /zra/conversations/{conversationId}/comments
PATCH  /zra/conversations/{conversationId}/comments/{commentId}
DELETE /zra/conversations/{conversationId}/comments/{commentId}
```

GET reads a conversation's comments and POST adds new ones. PATCH edits a comment and DELETE removes it, and both of these take a comment ID in the path.